**I've got a stack of long PDF reports and no time to read them all. Can Claude help, or is it only for text I type in?**

Claude can help with PDFs. You can upload a PDF and have Claude process and summarize it, which makes the contents easier to digest. This use is covered in the evaluation answers of the Claude Cookbook guide "Retrieval augmented generation" (July 2, 2024), where Claude 3 Haiku generated answers and Claude 3.5 Sonnet judged them. Both the generated answer and the reference answer centered on the same function: uploading PDFs so that Claude summarizes what is in them.